**Q: My team bounces between Zoom and Teams. I assume the Meeting.ai plugin for Claude can join and take notes on both?**

It is meant to cover both, and Google Meet as well. The relevant skill in the Meeting.ai plugin is meeting-ai-record-meeting, which the Claude marketplace listing describes as the one to use when a user wants Meeting.ai to record, join, or take notes for an online meeting on Zoom, Google Meet, or Microsoft Teams. Three related requests go to the same skill: transcribing a recording, checking whether a recording is done, and stopping a recording.